The automated test keeps failing: a developer at a fitness app company asserts that the figures computed by a script equal those an administrator reads on screen in Claude Enterprise, and they rarely agree.

Equality is the wrong assertion for the Compliance API Security posture endpoint (`GET /v1/compliance/organizations/{organization_id}/security_posture`). Its response leaves out some controls that the Security posture page counts, so both the passed number and the total can be lower. An automatic control with a failing check and a Completed attestation (a person's recorded statement about the control) in effect appears as Passed on the page, while the response rates it `failed`. That raises the script's `failed` count and lowers its `passed` count. Timing matters as well: each request and each page load evaluates every control again, so a setting can change in between, or fail to be read for one and not the other.